An instructional coach wants tiered lessons to quote her state's standard word for word, and she asks how the assistant pins down the right one before doing anything else.

In the `k12-lesson-differentiation` skill from Anthropic's anthropics/k12-teacher-skills repository, every subject starts the same way. When the Learning Commons Knowledge Graph connector is available, Claude is told to resolve the standard with the tool `find_standard_statement`. It passes `academicSubject` and `jurisdiction`, which is the U.S. state, whenever those are known.

From the standard it chooses, Claude extracts three things: the verbatim statement text, the standard's `code`, and its `caseIdentifierUUID`. The skill says to store that last identifier because it is required for all subsequent calls. In math, for example, the progression, misconception and learning-component lookups all take it as input.